On a language-practice app, learners watch Claude's reply stream onto the screen, and what bothers them is the blank pause before anything shows. The developer wants one number that captures that pause when tuning the Claude API integration.

That number is time to first output, or TTFT, also called time to first visible output. It measures how long it takes until the first text or the first tool call appears. The clock stops after any thinking: if the model thinks before replying, that thinking time is part of the wait, and TTFT ends only when text or a tool call arrives. This metric is the best fit when someone watches the response stream, as the learners do. The alternative, time to last token (TTLT), runs until the full task is finished.